**Logging who consented to a Zoom cloud recording on Windows**

To print the name of a participant who agreed to a recording, the Zoom plugin's Windows Video SDK example (anthropics/knowledge-work-plugins) calls `getUserName()` on the user object and sends the result to the wide output stream `std::wcout`:

```cpp
std::wcout << L"User gave recording consent: " 
           << user->getUserName() << std::endl;
```

The variable `user` is an `IZoomVideoSDKUser*` that the SDK hands to the application's delegate. It arrives as the single argument of the callback `onUserRecordingConsent`, which exists to report a user who gave recording consent.